The `messages` array in the Ruby Model Context Protocol (MCP) client tutorial holds the conversation history sent to Claude. After tools run, it gains two entries in order: Claude's response as an `assistant` message, then a single `user` message with all tool results. Each `tool_use` (Claude's request for a tool) must have a matching `tool_result`.

```ruby
messages << { role: "assistant", content: assistant_content(response) }
messages << { role: "user", content: tool_results }

response = chat(messages, available_tools)
```

Here `assistant_content` and `chat` are the client's own helper methods.